The Messages API is the alternative to batching in a workspace on Enterprise Frontier Safeguards (EFS), Anthropic's beta Zero Data Retention arrangement. Each request can be sent through it on its own. This works for an organization that can't use the Batch API in its EFS workspace, and for one that can but prefers to avoid the batch limits. Among those limits, batches have no Transcript (the readable copy of a prompt and response), so the organization's team can't review batch requests.